`client.organization.workspaces.create` in the Anthropic Python SDK creates a new Claude Platform workspace through the Admin API. Place an Admin API key in the `ANTHROPIC_API_KEY` environment variable, build the client, and pass a `name`. The returned object exposes the new workspace's `id` and `name`.

```python
client = anthropic.Anthropic()

workspace = client.organization.workspaces.create(name="Production")

print(f"id: {workspace.id}")
print(f"name: {workspace.name}")
```